**My understanding is that the Shopify Customer Support by Chatway plugin only looks at the live chat on my website. Is that correct?**

No, the listing describes wider coverage. In the Claude marketplace, Shopify Customer Support by Chatway is said to prioritize tickets and uncover recurring complaints across five channels: website live chat, WhatsApp Business, Instagram DMs, Facebook Messenger and email. Website chat is only one of the five. Going by that description, a complaint that keeps coming up in Instagram DMs or in email is within its scope, as is one raised in the live chat on your site.